# Tasks in MCP proposal SEP-1686: the concept

SEP-1686, titled Tasks, is a Model Context Protocol (MCP) proposal created on 2025-10-20 that now has Final status. It is kept as a historical record of the experimental tasks feature that shipped in the `2025-11-25` specification, and protocol changes made after finalization do not appear in it. The draft MCP specification takes tasks out of the core protocol and places them in the `io.modelcontextprotocol/tasks` extension, which is the subject of SEP-2663.

**What a task is.** The proposal defines a task as a durable state machine. It wraps a request and carries information about that request's execution state. Tasks have two intended uses: polling by the requestor, and retrieving a result at a later time.

**Who takes part.** The party that sends a request is the requestor, and the party that handles it is the receiver. Either a client or a server can be the requestor, because the role follows the direction of communication. Every task has a task ID that identifies it uniquely, and the requestor is the one that generates it.

**Who controls what.** SEP-1686 calls tasks application-driven. Receivers keep tight control over which requests support task-based execution, which may be none at all, and they manage the lifecycle of each task. Requestors have two duties of their own: they augment requests with tasks, and they poll for the results.

**What is left open.** No particular user interaction model is mandated. An implementation is free to present tasks through whichever interface pattern suits its needs.